The message **Only accessible from private projects**, shown on a dimmed option in a Claude project, means that Google Drive files can't be added there because the project isn't private. In a private project the option is usable, and a file can be chosen from a list, found by search, or identified by pasting its Google Drive URL. The route begins at **Add** or **+** in the project's **Files** or **Context** section and continues with **Drive**.